The launch-review skill belongs to the product-legal plugin in Anthropic's claude-for-legal GitHub repository. It carries out a full legal review of a product launch, measured against the team's own review framework and its risk calibration, which records what blocks a launch at that particular company. The output is a review memo that goes category by category and follows the team's house format. The skill states its goal in terms of the reader: a product manager (PM) "reads it and knows exactly what has to happen before they ship."